**Telling an owner which option is fragile**

Faced with a choice between a fragile automation and a task done by hand, such as exporting a CSV each week, the hand-done option is often the right one to recommend. Business owners also respect hearing plainly which option is which. Both claims come from Anthropic's Small Business plugin, whose build-connector skill gives them to Claude as guidance for connecting an owner's tools.